**Design note: controlling token spend in a long-running Claude coding agent**

*Context.* A team has a coding agent built on the Claude Messages API and plans a version on Claude Managed Agents, using Claude Opus 5.6. This note records how spending is controlled.

*Model support.* On the Claude API, effort is available for the same models in the Messages API and in Managed Agents: Claude Opus 5.6, 5.5, 5, 4.8, 4.7, 4.6 and 4.5; Claude Sonnet 5.6, 5.5, 5 and 4.6; Claude Haiku 5.5; Claude Fable 5.2, 5.1 and 5; and Claude Mythos 5.2, 5.1, 5 and Mythos Preview. Claude Opus 5.6 is covered in both products. The feature is eligible for zero data retention and HIPAA readiness.

*Placement.* Effort, the setting for how many tokens Claude spends responding, is always on in Managed Agents. It goes in the `effort` field of the agent's model object, or in the model override of a session. Leaving it empty applies a default, and for some models that default is not the one the Messages API uses. The team will set the level in both versions so that their behavior does not depend on defaults.

*Level.* Agentic coding and complex reasoning gain from higher effort, so the coding work gets a higher level. `low` is reserved for simple or speed-sensitive jobs, where it can markedly reduce cost and response time.

*Related feature.* Task budgets are a separate Claude Platform control. A task budget is an advisory token budget covering the full agentic loop, and it helps the model regulate itself on long agentic tasks.